**The `sampling.tools` client capability in MCP**

`clientCapabilities.sampling.tools`, also written `sampling { tools {} }`, is a client capability introduced by SEP-1577, a Model Context Protocol (MCP) proposal created on 2025-09-30. It fences tool use in sampling. If a request defines tools or `toolChoice` while this capability is missing, `sampling/createMessage` MUST throw an error. SEP-1577 is historical, and the current MCP specification governs.

```typescript
interface ClientCapabilities {
  ...
  sampling?: {
    context?: object;
    tools?: object;
  };
}
```